**Firewall question: which hosts does in-app Entra ID sign-in need from Claude Code, and what account do developers use?**

For in-app Entra ID sign-in (**Foundry** with **Interactive sign-in** on the Enterprise Admin Console's **Connection** page, Claude Code 2.1.345 or later), both the developer's terminal and the developer's browser must reach `login.microsoftonline.com`. Check the **Entra ID sign-in flow** field as well. When it is `device-code` or empty, the browser must also reach `microsoft.com`.

As for the account, each developer signs in with a Microsoft Entra ID account that has access to your organization's Microsoft Foundry resource. Signing in to your organization from Claude Code tells it where to send requests, but that sign-in doesn't grant access to Foundry.